**Can I tell which of our plugins bundle an MCP server, and who created them, without unpacking archives?**

Yes. Plugin objects in the Claude Enterprise Plugins API describe their contents in `components`, whose entries have a `type`, a `name` and a `description` that can be null. An MCP server, a connection from Claude to tools and data in another system, appears like this:

```json
{ "type": "mcp_server", "name": "crm", "description": null }
```

A skill appears with the type `skill`. Two more fields describe the contents: `content_scan`, holding `status`, `assessment` and `reason`, and `reach`, with a value such as `"remote"`. The creator is in `created_by`, for example an `api_actor` with an `api_key_id`. The remaining ownership and access fields are `owner`, `marketplace_id`, `organization_installation_preference` and `organization_installation_preference_inherited`.